**Authenticating and connecting the self-hosted Managed Agents admin CLI**

Managing environment keys on a self-hosted Claude Managed Agents server requires a route to the server and the server API key. The route is either a port-forward kept running in another terminal, which exposes `http://127.0.0.1:8400`, or another address where you reach the server without forwarding. The credential sits in `ANTHROPIC_API_KEY` and is piped in. In `cma-server-admin`, the address goes to `-base-url`, and `-key-file -` accepts the piped key:

```bash
echo "$ANTHROPIC_API_KEY" | ./cma-server-admin mint-key \
  -base-url http://127.0.0.1:8400 -env env_01595EKxaaTTGwwY3kyXdtbs -key-file -
```